Running a long automated research job, Kwame wants to use the built-in strategies for managing what stays in a model's context. He has several candidate models and needs to find out which strategies each one offers.

The `BetaContextManagementCapability` object in the Claude platform's beta Models API gives him that. It has an overall `supported` boolean and one entry for each of three context management strategies: `clear_thinking_20251015`, `clear_tool_uses_20250919` and `compact_20260112`. Each entry is either a `BetaCapabilitySupport` object, which holds a single `supported` boolean, or null. An example with made-up values:

```json
{
  "clear_thinking_20251015": { "supported": true },
  "clear_tool_uses_20250919": { "supported": true },
  "compact_20260112": null,
  "supported": true
}
```

Since any of the three entries can be null, Kwame's code checks for null before reading `supported` inside it.